Up to 20 deployments arrive per page when Managed Agents (beta) deployments are listed on the Claude API with `GET /v1/deployments` and no page size is given. A caller can choose a different cap, such as 50 results, but never more than 100 per page. The query parameter that controls this per-page maximum is `limit`.

```
GET /v1/deployments?limit=50
```